Priya builds data pipelines and has attended the meetings of a Model Context Protocol (MCP) working group for months. The group needs someone to run it, but she assumes that only people with merge rights over an area qualify, so she has stayed quiet.

She qualifies sooner than she thinks. On the MCP contributor ladder, the WG Lead (working group lead) and IG Facilitator (interest group facilitator) roles require Member status, not Maintainer status. A Member is an established, active contributor, while a Maintainer is the steward of a named area and holds merge rights there. Once Priya is a Member, she meets the status requirement for WG Lead, and her work in that role counts toward advancement to Maintainer. The requirements, sponsorship and duties of both roles are defined in MCP's Working Groups and Interest Groups rules, which she should check first.